The audit-xls skill, included in the Earnings Reviewer plugin on the Claude marketplace, audits a spreadsheet for formula accuracy, errors and common mistakes. Its scope can be set at one of three levels: a selected range, a single sheet or the entire model. The audit of an entire model includes financial-model integrity checks, such as whether the balance sheet balances.